**Is 6 years a floor for local session transcripts?**

*We're about to set a custom conversation retention period of one year. I figure transcripts from sessions on people's laptops still get the 6-year minimum in the Claude Compliance API, right?*

Six years is a default, not a minimum. Once your organization sets a finite custom conversation retention period, that period governs local session transcripts (sessions on users' machines), even when it is shorter than 6 years. Plan around your one-year setting.

The change can't be undone for transcripts that have already expired: lengthening the period later does not restore them. Identify each local transcript that you must keep past the custom period, and export it to your own archive before the period runs out.